Asked for a child's medicine dose in an application without web search, Claude Haiku 5.5 can be set to name no remembered figure and to send the parent to the label's dosing chart, a pharmacist, or the child's doctor. The same referral happens when a search runs but the product's label doesn't turn up. Claude Sonnet 5.6 and the models that share one text, such as Claude Opus 5.5 and Claude Sonnet 5, receive this rule too. It comes from the medication dosing block, the `<medical_guidance>` text that the developer copies into the system prompt.